**Q: I heard the new MCP inspector is a browser-only thing. True? Who's building it?**

That is only partly right. The Inspector V2 working group of the Model Context Protocol (MCP) focuses on a new web-based MCP inspector, but the work includes a shared core across three interfaces: Web, CLI (command-line interface), and TUI (terminal user interface). The browser is therefore one of three surfaces that the common core spans. Cliff Hall, Ola Hungerford, and Bob Dickinson lead the group. To follow the work on Discord, look for the channel `#inspector-v2-wg`.